GC AI's Co-founder and CEO, Cecilia Ziniti, set out what the in-house legal platform required from a model: "We needed models that could produce clear, structured outputs that lawyers could review quickly and integrate into their work." She said this rests on trust in the process and the sources, on minimizing hallucination, and on letting the lawyers and legal teams in the loop verify results and work at their own speed.